**Q: The claude.ai import wizard in Claude Desktop on third-party (3P) flagged a download problem, though chats still work. My plan is to delete the old Claude Code binary to force a clean fetch. Good idea?**

Don't remove it. When the Claude CLI binary (the agent helper) fails to download and an earlier version is on the device, sessions in the Claude tab still run on that version. A message in the claude.ai import wizard can therefore be the first sign of the failure. Conversations and tasks need the earlier version until the download succeeds.

One limit applies: in Claude Desktop 19.28495.1 or later, they run on an earlier version only if it is Claude Code 2.1.308 or later. To retry the download, start a new conversation or task.